**sec-default and the working-copy events**

Claude Code's built-in sec-default mod continues `vcs.isolate`, `vcs.list`, `vcs.status` and `vcs.release` past the user tier, where a person's installed plugins run, while managed settings hold a `WorktreeCreate` or `WorktreeRemove` hook. It does the same with no policy to read. A person's plugin then cannot make, list, read or remove a working copy in place of the organization's hooks. In other cases the four events pass, with one exception: a `vcs.status` with no `name` about a system other than Git asks past the user tier first.